**Briefing: Anthropic's October 2026 look back at what Claude shipped**

Anthropic listed a live webinar called "Claude Rearview Roadmap Review: October 2026" for Oct 22, 2026, from 2:00 to 2:45 PM PT. In the session, the Anthropic product team was to look back at what had shipped and explain what each change meant for an organization's admins and users. The listing named two featured speakers: Steph Soderborg, of Product Strategy & Operations at Anthropic, and Isaac Payne, of Enterprise & Solutions Marketing at Anthropic.

**The reasoning Anthropic gave.** The webinar page says that Claude ships across chat, Cowork, Claude Code and the Claude Platform every month. It argues that an organization's rollout plan depends on knowing what has changed and what matters the most, and that release notes can't tell an organization which of the changes matter for it.

**The subjects announced.** The agenda promised to identify which recent launches were ready to turn on, together with the admin settings that came with them. It also covered what had changed in three areas: Claude apps, enterprise controls and the Claude Platform. Attendees were to be told where to find setup guides for everything that the session covered.